# Office hours: four quick questions about starting on Claude Managed Agents

These questions came up in a drop-in hour about Claude Managed Agents, which is in beta.

**Ines asked whether she could skip the manual setup.** She can hand it to Claude Code, which sets up the agent when given this command:

```text
/claude-api managed-agents-onboard
```

Without it, the work proceeds in four steps. Creating the agent comes first, setting up an environment (the configuration for where sessions run) comes second, starting a session is third, and streaming the agent's responses is last.

**Hao works on Claude Platform on AWS and wondered whether the quickstart applies to him.** It applies with changes. Its examples assume the Claude API, so he follows the setup steps for Claude Platform on AWS instead and adapts the examples. The same holds for anyone on Claude Models on Google Cloud (Anthropic managed).

**Ruth asked which authentication method to use for a nightly CI job on the Claude API.** Workload Identity Federation is the method for CI, and also for a server with an identity provider. Signing in through the `ant` CLI is recommended for local development, such as work on her own laptop. A Claude API key placed in `ANTHROPIC_API_KEY` is a further option.

**Omar has prompts written for Claude 4-series models and asked which of those an agent can use.** Six are supported:

- Opus: `claude-opus-4-8`, `claude-opus-4-7`, `claude-opus-4-6`, `claude-opus-4-5-20251101`
- Sonnet: `claude-sonnet-4-6`
- Haiku: `claude-haiku-4-5-20251001`

The Opus 4.5 and Haiku 4.5 IDs carry dates, while the other four do not.